An analyst's script at a furniture retailer saved the identifier of a Claude-enabled Slack channel last quarter. Today every request with that identifier returns 404, although Claude is plainly set up in the channel. Gideon, who owns the script, wants to know what happened.

The identifier is the read-only `id` of the `anthropic_beta_claude_tag_slack_channel` resource in the Anthropic Terraform provider (public beta). It starts with `slch_` and stays the same for as long as the channel is set up for Claude Tag, with one exception: a channel that is not configured can get a new one. A channel that is removed and set up again also has a new `id`.

Retrying will not help, because the old `id` keeps returning 404. Gideon finds the new one by looking the channel up by its Slack identifiers, the `channel_id` and `workspace_id`.